# Worked Example: Matching a Team's Tools to the HR Plugin's Placeholders

Suppose an HR team runs on BambooHR, Greenhouse, Google Calendar and Microsoft Teams, and it installs the HR plugin from Anthropic's knowledge-work-plugins repository:

```bash
claude plugin marketplace add anthropics/knowledge-work-plugins
claude plugin install human-resources@knowledge-work-plugins
```

The plugin's files write `~~category` wherever a tool is meant, and the placeholder stands for whatever the user connects in that category through an MCP (Model Context Protocol) server. The team sorts its four tools accordingly.

**BambooHR maps to `~~HRIS`.** HRIS means human resources information system. The plugin includes no server here and lists Workday, BambooHR, Rippling and Gusto as options. Once the team connects BambooHR, `~~HRIS` refers to it. At another company the same placeholder might mean Workday, or any other HRIS with an MCP server.

**Greenhouse maps to `~~ATS`.** This is the applicant tracking system category, and it also comes without an included server. Greenhouse is one of four listed options, alongside Lever, Ashby and Workable.

**Google Calendar maps to `~~calendar`.** It is the server that the plugin includes for calendars, and Microsoft 365 is the listed alternative.

**Microsoft Teams maps to `~~chat`.** The included chat server is Slack, so this team is using the other option named for the category.

Of the four tools, only Google Calendar matches an included server. BambooHR, Greenhouse and Microsoft Teams all appear among the plugin's other options.